A program manager must report to leadership on whether a trial of an AI analysis tool is paying off, and she wants numbers instead of anecdotes.

In the pilot phase of Anthropic's Claude Science adoption roadmap, champions (the scientists leading the trial) run real analyses on real lab data, hold weekly check-ins, and measure against criteria defined upfront. The roadmap names three metrics.

Cycle time is the most common. It compares how long the analysis took before Claude Science with how long it takes after, on the same dataset class. Keep-rate is how often a scientist or PI (principal investigator) trusts the result without re-running it by hand. Cold-reproduce rate tracks reproducibility: whether a different scientist, handed an artifact's provenance bundle, can re-run it cold.

Since the criteria are defined upfront, she sets them before the champions' first analyses begin.